**Q: Our organization has a HIPAA-ready Enterprise plan for Claude. Since Claude Code comes with my seat, it falls under the HIPAA-ready offering as well, right?**

No, and the distinction matters. On a HIPAA-ready Enterprise plan, your seat does include Claude Code, the command line tool that gives you Claude models in the terminal. However, Claude Code is not covered under the HIPAA-ready offering. Being included in the seat and being covered by the offering are two separate things: the first means that you have access to the tool, and it does not imply the second. If you can install Claude Code and sign in with your Enterprise account, don't read that as a sign that the HIPAA-ready coverage extends to it.